A sales operations manager is puzzled. Her team's small Zoom integration makes few calls, yet it started getting rejected the week another department launched a busy reporting tool on the same company account. The Zoom plugin's rate-limits reference, in Anthropic's knowledge-work-plugins repository, explains how this happens: Zoom API rate limits are per-account, not per-app. They are shared by all users and all apps on the account, so one heavy app can impact others.

A separate app therefore does not come with a separate allowance, and the manager needs to look at what every app on the account is consuming, including the new reporting tool. The sharing also works in the other direction: upgrading the account increases limits for everyone. In the main REST API, for example, Light endpoints allow 30/sec on Pro and 80/sec on Business+.